No exception appears in the logs of a used-car comparison site, yet some buyers get a write-up that ends before any recommendation. The TypeScript service pins `@anthropic-ai/sdk` to a release older than 0.121.0 and relies on the SDK's tool runner (beta) with web search.

The version explains it. When the Claude API's server-side tool loop hits its iteration limit, the response carries `stop_reason: "pause_turn"`. TypeScript releases before `@anthropic-ai/sdk` 0.121.0, and Python releases before `anthropic` 1.1.0, end the runner on that paused turn and return it as the final message, with no error.

On those versions, handle `pause_turn` in a manual loop: append the response unchanged to `messages` as an assistant message, send the request again and cap the resumes. Upgrading is the other route, since the runners from those versions onward resume by themselves, counting each resume toward `max_iterations`.